Without `--web`, `ant beta:sessions connect` shows only part of a multiagent Claude Managed Agents session. Its terminal view follows the primary thread and no other. That thread does contain the messages that pass between the coordinator and its subagents, so those exchanges remain visible. For the rest, Anthropic's `ant` CLI offers the browser viewer, started with `--web`, which follows every thread of the session.